**`organization_icon_updated` and `organization_icon_deleted`**

Both names are activity types in the feed that Anthropic's Compliance API serves at `GET /v1/compliance/activities`. `organization_icon_updated` (object `OrganizationIconUpdated`) records that the organization's custom icon was uploaded or replaced. `organization_icon_deleted` (object `OrganizationIconDeleted`) records that the custom icon was deleted. Either value can be passed to the `activity_types[]` query parameter, which cannot be combined with `exclude_activity_types[]`.